Coming back to a coding session after time away means recovering where the work stood. Claude Code 2.1.108 addressed this with a feature called recap, which supplies context on return. Users adjust it through `/config` or request one manually by typing `/recap`. For anyone running that version with telemetry turned off, the environment variable `CLAUDE_CODE_ENABLE_AWAY_SUMMARY` forces it on.